Before the year-end freeze, an IT change manager at a hospital supply distributor was filling in a calendar of upcoming software changes. Her company uses Claude on an Enterprise plan, and she needed the date when the option for approving official queries would become active without anyone enabling it.

For most Enterprise organizations, certified queries in Claude Data turn on by default on January 6, 2027. The date applies to most Enterprise organizations, not to every one. Certified queries let a data team certify the official queries it has approved so that new dashboards can reuse them, and any chart built on a certified query carries a badge. Her calendar entry should cover certified queries only, because live sharing, the related feature for showing dashboard results through the sharer's connections, stays off by default on Enterprise plans.